The lead-finder skill in Anthropic's Small Business plugin requires every buying signal, meaning evidence that something is happening at a prospect now, to carry a date and a source. Its scoring guide contrasts a bare "Expanding", which is a rumor, with "Filed a permit for a second location on Mar 14, county records", which is a reason to call this week. The skill also tells Claude never to invent a signal, on the grounds that fabricated triggers destroy the owner's credibility on the first call and end the owner's trust in the skill.